**Set up organizations** or **Accept terms**, or a similar button, can appear in Anthropic's Verification Portal where the Enterprise Frontier Safeguards (beta) application would normally be. It means your company is already eligible and can move on to Finish setup. For companies that do submit, the application's page then shows **In review**. A message saying the organization isn't eligible yet, shown in place of that status, means the portal didn't send the application, and no decision will follow.